**What do we need in place before offering ZDR on Claude to our customers?**

*Putting together a project plan. What are the prerequisites, and does the legal part have to wait for engineering?*

Offering zero data retention (ZDR) to end customers, the customers of your Claude-based product, has three prerequisites:

1. An organization for end-customer traffic. Also find out whether your company's own usage needs a separate organization.
2. A user profile ID on the requests of the end customers you offer ZDR to. You create user profiles, attribute requests to them, and then check your traffic.
3. An admin who can accept Anthropic's terms.

Obtaining the terms needn't wait. You can get them while the organization and the user profile IDs are still being set up.